The Message Batches API was priced at 50 percent of the standard API cost. Its role in the Claude API is to process large batches of messages asynchronously. Anthropic opened it as a beta on October 8, 2024, and on December 17, 2024, it became one of the features available in the Claude API without a beta header.